**`bun run setup` is missing from the Slack Managed Agents app. Replacement?**

That command was removed when the Slack × Claude Managed Agents app moved from `anthropics/claude-cookbooks` to `anthropics/claude-quickstarts`. In the claude-quickstarts version, the agent and its environment are defined in YAML files matching `agents/slack-assistant/*.yaml`, and they are created with a setup script and the `ant` CLI, a command-line tool:

```
./agents/setup.sh
```

In Claude Managed Agents, Anthropic's hosted runtime for stateful, tool-using agents, you define an agent and a sandboxed environment once and then run them in sessions. The claude-cookbooks README says that the app behaves the same after the move, and it counts this setup change as one of three differences.